**Q: Logs show my executor asks its advisor for help on nearly every job. That's the pattern working as intended, right?**

It is a warning sign for cost. In the advisor pattern, one model (the executor) does the task and consults a stronger one, and a consult that fires on most tasks costs more than running the stronger model itself. Anthropic saw this on the Chartography chart-reading benchmark with Claude Managed Agents on August 30, 2026. A low-effort Claude Opus 5 executor consulted a Claude Fable 5.1 advisor on 88% of tasks and averaged 65.0 at $0.47 USD a chart. Fable 5.1 alone at `medium` scored 67.5, a match within run-to-run noise, and the pairing cost about 1.8 times as much per task.